Camille's Claude Code background work has stopped responding in the middle of a long documentation rewrite. She is tempted to hunt through the process list and kill things by hand, but she doesn't want to end the jobs still in progress.

Background sessions in Claude Code are hosted by a supervisor, and the way to recover from an unresponsive one is:

```bash
claude daemon stop --any
```

Here `--any` confirms stopping an on-demand supervisor, which is the default. In this form the command stops both the supervisor and the sessions it hosts.

Because Camille wants her sessions to survive, she adds `--keep-workers`, which leaves background sessions running for the next supervisor to reconnect to:

```bash
claude daemon stop --any --keep-workers
```